**Does `ttlMs` start counting when an MCP task finishes?**

*My server returns MCP tasks to Claude Code and keeps results for one hour after a job ends. I assumed `ttlMs` should just be that hour.*

The clock starts earlier than that. `ttlMs` reports, in milliseconds, how long your MCP (Model Context Protocol) server keeps the task, counted from the task's creation. Add your longest run time to the time you keep the result. For a job that takes up to 30 minutes and a result kept for one hour, that is 90 minutes:

```json
"ttlMs": 5400000
```

If your server keeps tasks with no time limit, send `null` instead of a number. The field goes in your `tools/call` answer and in your `tasks/get` responses.